**Q: I want to add a review rule to the Anthropic C# SDK repo. Can I edit REVIEW.md anywhere I like?**

No. In the GitHub repository anthropics/anthropic-sdk-csharp, home of the official Anthropic SDK for C#, a generator writes most of REVIEW.md. The file holds code-review instructions in two kinds of list: issues to report as Important, as well as functional bugs, and issues not to report. Rules for reviewing the repository's hand-written code go under the heading "This repository's own rules", which has its own report and don't-report lists. A change anywhere else in the file belongs in the generator, so check which part your rule touches before you edit.